**I created a Claude Managed Agents session and nothing happened. No output, no activity. Is it broken?**

Probably not. Sessions in Claude Managed Agents (beta) have a two-step lifecycle, and you have done only the first step. Creating the session comes first; sending it a user event, such as a `user.message`, is what starts the work.

If you would rather skip the second request, supply the opening events when you create the session. The field is called `initial_events`, and it merges both steps into a single call. Its spelling depends on the SDK language: Java and PHP use `initialEvents`, while C# and Go use `InitialEvents`.